Writing hundreds or thousands of test inputs by hand is one option, but Claude can also be asked to generate them. Both methods are ways to produce the sample questions or requests that a prompt gets tested against, and in real evaluations the number of records may run from tens into the thousands. That collection of records is the eval dataset, created in the second step of a prompt evaluation workflow for the Claude API.